**I'm new to Claude Managed Agents and haven't configured anything about thinking. Does that mean my agent won't think at all?**

No. When you send no thinking setting, Claude Managed Agents applies its own settings for each model, so the model can still reason before answering, and how often it does differs between models.

Anthropic recorded this on an internal set of 79 scripted agent tasks, sending no thinking setting for either model. Claude Haiku 5.5, with effort set to `medium`, used thinking in 59% of requests. Claude Haiku 4.5 used it in 22%. If you compare those two models this way, you are comparing them as served, since leaving the setting out does not give them equal thinking behavior.